The `incident-sitrep` skill of the claude-tag-oncall plugin for Claude Tag has two ways of posting its situation reports in a Slack incident channel. It replies in the thread when someone asks, or it posts top-level on a sparse schedule, hourly or slower, until the incident is resolved. Its facts come only from the people in the channel and from Claude's own reads. Customer, exec and support versions are produced for a person to review and send.